**Swapping the placeholder for the real `whsec_...` secret**

The first deploy of the claude-quickstarts Vercel self-hosted sandbox demo carries a placeholder webhook secret. The real one, beginning `whsec_`, is put in by running `vercel env rm ANTHROPIC_WEBHOOK_SECRET production`, then `vercel env add ANTHROPIC_WEBHOOK_SECRET production`, then `vercel deploy --prod` a second time. That secret is issued when the endpoint is registered in the Console (Manage -> Webhooks). Registration must be in the workspace that holds the environment, must use the event `session.status_run_started`, and points to `https://<project>.vercel.app/api/webhook`.